`claudeServerToolActivity(for:)` tells which server-side tool call a transcript segment stands for in Claude for Foundation Models (Swift, beta, OS 27 betas). A response entry's segments run in the order the model produced them: prose sits in text segments, and an empty segment holds the place of each search, fetch or code run. A call appears as soon as the model issues it, and its `outcome` is filled in when the result arrives in the same response. For a `LanguageModelSession` named `session`:

```swift
for case .response(let entry) in session.transcript {
  for segment in entry.segments {
    if let activity = entry.claudeServerToolActivity(for: segment) {
      if case .webSearch(let search) = activity.content { print("Searched for \(search.query)") }
    } else if case .text(let text) = segment {
      print(text.content)
    }
  }
}
```